**Worked Example: A Four-Message Sequence to Ridgeline Property Group**

The output template of the outreach-composer skill, part of Anthropic's Small Business plugin (GitHub repository anthropics/knowledge-work-plugins), contains a sample with made-up people and companies. In it, a sender named Ray writes to Dana Whitfield at Ridgeline Property Group.

Its top lines fill in the template's heading and its two labels. "Voice:" reports what voice was matched (or that a profile was just built), and "Hook:" gives the specific thing behind the outreach and its origin:

```
## Outreach — Ridgeline Property Group (Dana Whitfield)

Voice: Matched to your profile — short sentences, "Straight answer," "Thanks, Ray."
Hook:  Permit filed for the Kellogg Street building, Mar 14 (county records).
```

Message 1 appears in full under the subject "Kellogg Street", opens with the permit filing and sends immediately. Messages 2–4 appear only as table rows giving #, Day, Subject and Angle, with full text offered on request. On day +4 the follow-up cites a customer result: Corwin & Bay went from 9 contracts to 1 and saved 14%. Day +11 brings a heads-up about a new commercial refrigerant rule, useful to the prospect either way. The sequence ends on day +21 with "Last one from me", a clean close-out that leaves the door open.

If the owner edits a draft, the skill tells Claude to fold every correction into the shared voice profile file, `../../../shared/voice-profile.md`, and to confirm in one line. The template's sample confirmation reads:

```
Updated. Cut "just following up" from message 2 and noted it in your voice
profile so it won't come back.
```

According to the skill, that final clause is what makes it feel like it is learning rather than being re-corrected every week.